**Questions to ask before adding LetsFG to Claude**

*What does the plugin do?*
LetsFG appears in the Claude marketplace as "Book the best flights or hotels." It checks options and real trip costs ahead of payment, then books the flight or the hotel for the user. The reasoning behind it, in LetsFG's words, is that "the cheapest ticket is not always the cheapest trip, and the same hotel room is not the same price everywhere."

*Do card details go into the chat?*
According to the LetsFG listing, they do not. Payment runs on letsfg.co, outside the chat, and the listing says that neither Claude nor LetsFG sees the card details. The tool list does include one named `change_payment_method`.

*Are there tools beyond searching and booking?*
Yes. Two are named for destinations: `explore_destinations` and `present_destinations`. Three are named for preferences: `add_preference`, `get_preferences` and `remove_preference`. The traveller's own information has `get_traveller_profile` and `edit_my_details`, and `answer_booking_question` is listed as well.

*Is English required?*
LetsFG states that it works in 15 languages. Its listing gives sample phrases such as "vuelos baratos" and "vols pas chers."

*Who is it suited to?*
Going by the listing, it fits a traveller who wants the comparison done before paying and the purchase carried out afterwards, with payment handled on LetsFG's own site and not inside the conversation with Claude.